Priya, a backend engineer at a language-tutoring startup, has a bot that joins lessons on a Linux server, but it can't hear anything yet. She wants the sound from the call delivered to her C++ code.

The Zoom plugin for Claude covers this in its guide to the Zoom Meeting SDK for Linux. Raw audio arrives through a delegate, which is a class the app writes and the SDK calls with audio data. Priya includes `rawdata/rawdata_audio_helper_interface.h`, subclasses `IZoomSDKAudioRawDataDelegate`, and subscribes after the bot has joined the meeting:

```cpp
#include "rawdata/rawdata_audio_helper_interface.h"

class ZoomSDKAudioRawData : public IZoomSDKAudioRawDataDelegate {
    // audio callbacks
};

// Subscribe after joining
IZoomSDKAudioRawDataHelper* audioHelper = GetAudioRawdataHelper();
audioHelper->subscribe(new ZoomSDKAudioRawData());
```

`GetAudioRawdataHelper()` returns an `IZoomSDKAudioRawDataHelper*`, and `subscribe` takes an instance of her delegate subclass.